**Comparison: Server-to-Server OAuth and Webhook Only Apps on Zoom Marketplace**

Zoom Marketplace offers 3 app types, according to the App Types reference in the partner-built Zoom plugin for Claude (part of Anthropic's knowledge-work-plugins repository). The General App is the flexible type, with configurable surfaces, embeds, OAuth and webhooks. The other two, Server-to-Server OAuth and Webhook Only, have narrower purposes and are compared here.

| | Server-to-Server OAuth | Webhook Only |
|---|---|---|
| Purpose | Backend automation | Event notifications only |
| Authorization | No user authorization or user interaction | No OAuth tokens needed |
| Reach | Accesses the developer's own account's data | Receives events and makes no API calls |
| Events | Can include webhooks and WebSockets | Receives events |
| Best for, according to the reference | Automation, reporting, integrations | Event logging, triggering external workflows |

Both types can receive events, since a Server-to-Server OAuth app may include webhooks. They differ in whether the app can also call Zoom's APIs. A Webhook Only app has no API access at all, whereas a Server-to-Server OAuth app works with the account's data from a backend and needs nobody to interact with it.

The reference gives a rule based on that difference. A Webhook Only app should be used only when events are all that the integration needs. An integration that must both receive events and call APIs should instead add webhooks to a Server-to-Server OAuth app or to a General App.